# Questions about Claude Code mods that seem not to be running

**My mod's drawing is missing in the Desktop app. Did the mod fail to load?**

A drawing that works in the terminal and is absent in the Desktop app or VS Code points elsewhere. Either the app doesn't draw that render site or element, or the VS Code extension draws nothing for mods in that kind of session. The mod's other hooks continue to run. The render sites table and the elements table show what each app draws.

**Which VS Code sessions draw nothing for mods?**

Any session on an extension older than 2.1.299 draws nothing in the chat panel. An extension older than 2.1.304 also draws nothing when the session skips the feature-flag fetch, which is the case on Amazon Bedrock, Google Cloud's Agent Platform and Microsoft Foundry, and for others such as a Claude apps gateway session. Updating the extension solves it, and so does running `claude` in VS Code's integrated terminal.

**I edited the mod's source and nothing changed. Why?**

The plugin may have been copied at install, in which case Claude Code is executing that copy and not the files being edited. Start Claude Code with `--plugin-dir` aimed at the working copy:

```bash
claude --plugin-dir ./first-mod
```

**How do I confirm that the working copy is the one that loaded?**

Write a debug log with `claude --debug-file ./mod-debug.log --plugin-dir ./first-mod`. A mod loaded through `--plugin-dir` is listed under its name followed by `@inline`, as in `first-mod@inline`.